**Paused workflow runs need a message to resume**

A workflow run that paused with its agent stays paused after the agent is unpaused on a self-hosted Claude Managed Agents server. The time it spends paused counts toward the run's time limit. Continuing the run takes one more step from you: send its session a message that asks the agent to resume the run.